A Claude Code user working with Apollo Router, Apollo Federation or Apollo Connectors can get agent skills for those technologies from a single plugin. That same plugin also reaches Apollo Client and Apollo Server, Apollo iOS and Apollo Kotlin, the Rover CLI and the Apollo MCP server. All nine appear in the Claude marketplace listing for Apollo Skills, a plugin of Apollo GraphQL agent skills.